**Deployment (Claude Managed Agents)**

A deployment, in Claude Managed Agents (beta), is a configured instance of an agent. It binds the agent to everything that the agent needs in order to run autonomously. Four things are bound this way: an environment, credentials, initial events and, optionally, a schedule. The Claude API represents a deployment as a `BetaManagedAgentsDeployment` object.